Sessions in a Slack channel can stay off your self-hosted runners even though the channel's name fits the pattern, and Claude won't post anything to explain it. Two causes are a guest in the channel, when that puts Claude on channel-only access, and sharing with another company through Slack Connect. Direct messages and group DMs are left out as well. In Claude Tag, these conversations are the stated exceptions to an environment set through a channel rule.